**"Claude is unavailable for this document"**

*A member sees this message in Word with Claude for Microsoft 365. We're on Claude for Government. What triggers it?*

That message appears on a file blocked by **File access rules (Microsoft 365)**. These rules use Microsoft Purview sensitivity labels that an administrator chooses, and they either block Claude on files with those labels or block attaching such files. There are no rules by default.

A rule can work in two ways: **Block** matching files, or **Allow only matching files**. Check the file's label against your rules. Also consider whether the add-in could read the label at all, because when it can't, the file is treated as blocked for every feature that has a rule covering it.